The Amazon Bedrock console makes a fresh IAM user each time it generates a long-term bearer token, the kind of Amazon Bedrock API key that lasts until its expiration date or, with none set, never expires. This matters to administrators restricting access to Claude in Amazon Bedrock. A Deny policy against long-term tokens that is attached to one IAM user applies only to that user's tokens. Any long-term token generated in the console afterward belongs to a different, newly created user and falls outside that policy.